Ruby's tool runner, part of Anthropic's Ruby SDK for the Claude API and in beta, automates tool execution but has no hook that returns tool results. They are still reachable through the message history. By the time `runner.next_message` returns, the runner has executed the turn's tools and appended their results as a user-role message, which is the last entry of `runner.params[:messages]`. Checking them at that point comes before the next request delivers them to Claude.

```ruby
message = runner.next_message
tool_results = runner.params[:messages].last
```